Zero Data Retention (ZDR) can be requested by an organization on Claude Platform on AWS, and the Anthropic account representative is the contact for enabling it. The platform follows the data retention policy of the first-party Claude API. A ZDR arrangement might not extend to every model. Covered Models, Claude Opus 5.6 among them, require 30-day data retention unless the organization qualifies to use them under ZDR.